After changing a prompt, a Claude Platform developer needs to know whether stray asterisks, unfilled placeholders like `[Practice Name]`, or details users shouldn't see still come through. Finding out takes several of the app's own inputs and a view of each reply that exposes every character the app would deliver. Each reply is checked against the faults the change was meant to remove. The technique is to run multiple inputs and read Claude's output as raw text.